Priya was building a tool that summarizes support tickets, and she copied her throughput settings from a friend's project at another company. His script sent requests to the Claude API at a steady clip without trouble, while hers kept getting refused at the same pace. She assumed something in her code was wrong.

One likely explanation sits outside the code. The rate limit on Claude API requests depends on the organization's usage tier, a level that defines an organization's spend limits and rate limits. Two companies on different tiers have different limits, so a pace that works for one may exceed the limit for the other.

Instead of borrowing someone else's numbers, Priya should open the Claude Console, check her own organization's current tier and limits, and size her request rate to those figures.